# Design note: Python tooling for an Agent Skill

**Context.** This Agent Skill formats and lints Python code, and it also parses HTML. Its `SKILL.md` instructions must give the agent a command for each job.

**Formatting and linting stay as one-off commands.** A one-off command calls an existing package directly and works well for a tool with a few flags. The skill uses `uvx`, the standard recommendation. It ships with uv, isolates each package's environment, and caches aggressively enough that repeat runs are near-instant.

```bash
uvx black@24.10.0 .
uvx ruff@0.8.0 check .
```

**The fallback is `pipx`.** It is a mature and reliable alternative that also runs packages in isolated environments, and it has broader availability through OS package managers (`apt install pipx`, `brew install pipx`). The version is written with `==` inside quotes:

```bash
pipx run 'black==24.10.0' .
pipx run 'ruff==0.8.0' check .
```

Python bundles neither runner, so either choice means a separate install.

**Parsing moves into a script.** As a single shell command, the parsing step was hard to get right on the first try, which is the point where a tested script in `scripts/` becomes more reliable. `scripts/extract.py` opens with PEP 723 inline metadata, a TOML block in comments that names its dependencies:

```python
# /// script
# dependencies = [
#   "beautifulsoup4>=4.12,<5",
# ]
# ///
```

`uv run scripts/extract.py` is the recommended way to execute it: uv builds an isolated environment, installs what the block declares and runs the file. Users with `pipx` can call `pipx run scripts/extract.py`, which supports PEP 723 too.

**Reproducibility has three parts.** The range `>=4.12,<5` is a PEP 508 specifier that pins the dependency. `requires-python` constrains the Python version. A lockfile created with `uv lock --script` gives full reproducibility.